**Replacing a compromised tunnel whose banner said "This is a beta tunnel"**

Some MCP tunnels in Claude Enterprise show a banner that reads "This is a beta tunnel." When such a tunnel is compromised and archived, its Helm values and Docker Compose directory are not carried forward to the replacement.

That rule affects the cleanup. Before the stored credentials are deleted, anything that can still run has to be handled, and the action depends on how the tunnel stack was deployed. On Docker Compose, the daily renewal is removed unless the directory is reused, and a beta tunnel's directory is not reused. On Argo CD, an Application that won't be reused is deleted, because automated sync would bring the Deployment back. For an install made with `kubectl apply`, the resources in that install's manifests are deleted from the cluster.

The rule also decides which files the new install starts from. A Helm user begins with a new `values.yaml`: chart 3 refuses both the values and the images of the research preview's chart 2. A Docker Compose user creates a new directory, because the old token or key can still be in the old `.env`.

The rest of the recovery matches that of any compromised tunnel, and the Owner and the engineer who runs the stack carry it out together. Any cluster or host that could be compromised is rebuilt or replaced first. The new tunnel is then set up through the Helm or Docker Compose setup with new tokens and a new certificate authority (CA), and the connectors are added again.